While reviewing an older Zoom Team Chat app at a property management company, Oluwaseun notices two settings that both seem to deal with verifying incoming events. He asks which one the team should rely on. The partner-built Zoom plugin in Anthropic's knowledge-work-plugins repository settles it in its Team Chat environment variable reference.

`ZOOM_VERIFICATION_TOKEN` is marked legacy only. It serves the legacy verification path, and its value is found in Zoom Marketplace's legacy fields for older apps. The reference gives a direct note: "Prefer secret-token signature verification over legacy verification token." That points Oluwaseun to `ZOOM_SECRET_TOKEN`, the recommended key for event/webhook signature verification, which he finds in Zoom Marketplace under Event Subscriptions -> Secret Token.